A solo construction lawyer has two jobs this week: send a letter pressing a contractor to pay her client, and prepare questions for a witness she will examine under oath in another case.

Two commands in the litigation-legal plugin (GitHub repository anthropics/claude-for-legal) cover them:

```
/litigation-legal:demand-draft
/litigation-legal:deposition-prep
```

`/litigation-legal:demand-draft` drafts a demand letter. It includes a privilege / FRE 408 gate, produces .docx output, supplies a post-send checklist, and offers to create a matter.

`/litigation-legal:deposition-prep` builds a deposition outline from documents, topics, impeachment and exhibits, all tied to the case theory, the account of why her side wins. Both results are drafts for her review, and the plugin gates consequential actions such as sending behind explicit confirmation.